**A stated period for one data type, an organization policy for another**

Six years is the retention period for Activity Feed data. No such number is attached to chat, file and project content from claude.ai, whose lifetime comes from the policy an organization sets under **Organization settings** on the Data and privacy page; a user's deletion can end it sooner. Both kinds of data are reachable through Anthropic's Compliance API, whose retention model stands outside the Legacy ZDR (legacy zero data retention) and HIPAA arrangements.